A product manager is sizing the budget for an assistant that reads material from the web for an engineering team. She knows the file sizes involved but has no idea how they translate into what Claude bills.

With the web fetch tool on the Claude API, fetched content costs standard tokens and nothing more, so she needs a token estimate per document type. Typical figures are:

| Content | Size | Approximate tokens |
| --- | --- | --- |
| Average webpage | 10 kB | 2,500 |
| Large documentation page | 100 kB | 25,000 |
| Research paper PDF | 500 kB | 125,000 |

By these estimates, one research paper uses about as many tokens as fifty average webpages, or five large documentation pages. She can multiply expected volumes by these counts and apply her model's token rates. If the largest documents would strain the budget, the `max_content_tokens` parameter limits fetched content.